Vilas Dhar, President of the Patrick J. McGovern Foundation, said that philanthropy has often navigated complex and important decisions "with technology that's not fit for purpose." He called Grant Guardian, the foundation's tool for reviewing nonprofit finances, an early example of how AI systems like Claude can help foundations engage more thoughtfully and better align their work with the needs of partners at the frontlines of social change.